**Network trouble by timing in Java, Ruby and PHP**

Three transport problems can interrupt a Claude API request. If the connection fails before any response, PHP raises `APIConnectionException`, Ruby raises `APIConnectionError` and Java raises `AnthropicIoException`. If the SDK stops waiting, those classes catch the timeout too, and Ruby can single it out with `APITimeoutError` placed first. If the connection is lost during a stream, only the Java and Ruby classes apply; PHP's `APIConnectionException` does not.

```ruby
begin
  # Claude API call
rescue Anthropic::Errors::APITimeoutError
  # client timeout
rescue Anthropic::Errors::APIConnectionError
  # other connection failure
end
```